A change manager at a construction company worries about switching on blocking for all Claude users in a single step. She would prefer to begin with nothing blocked, leave certain job roles out, and widen coverage gradually.

Inference hooks, the inline data loss prevention (DLP) feature that Anthropic launched in beta for Claude Enterprise on August 5, 2026, has three rollout options that match her plan. Shadow mode means always allow, so content is not blocked. Role-based exclusions leave chosen roles out, and percentage-based rollouts let her begin with a portion instead of everything. Anthropic offers these to simplify rollout. The company can also customize failure-policy tolerance, timeouts and other settings to match its own risk tolerance, which she can settle with the security team that runs the DLP server.